`config/mcp-proxy.yaml` is the file that holds the `mcp-proxy` fields when the Claude Enterprise MCP tunnel stack runs on Docker Compose. In that deployment, a CA bundle for `https://` routes reaches the proxy through a read-only bind mount on the `mcp-proxy` service. A Helm deployment uses different places for both: the fields sit under `gateway.config` in `values.yaml`, and the bundle is mounted with the values `gateway.extraVolumes` and `gateway.extraVolumeMounts`.